Whether a session-scoped permission rule blocks a renderer switch in Claude Code depends on the kind of rule. If a hook or SDK caller sent a permission update with the `session` destination, allow rules let the `/tui` restart proceed: they are dropped and Claude Code goes back to prompting. Deny and ask rules stop the switch, and `Cannot switch renderers in this session` then lists the reason `permission rules set for this session only`.